**Create**, the final button in the **New scheduled task** dialog, saves a Claude Code cloud scheduled task, closes the dialog, and opens the new task's detail page. The task then runs the next time one of its triggers (schedule, GitHub event, or API) matches. **Run now** on the detail page starts a run immediately. Cloud scheduled tasks in Claude Code, formerly called routines, are in research preview.